**Q: I do copyright enforcement and someone mentioned a Claude plugin command for DMCA work. What does it cover, and how do I call it?**

That is the takedown skill, invoked as `/ip-legal:takedown`. It belongs to the ip-legal plugin, also called IP Counsel, in Anthropic's GitHub repository anthropics/claude-for-legal. The skill does three jobs: it drafts a DMCA takedown notice, it triages a takedown notice that you received, or it drafts a §512(g) counter-notice. Its argument hint is `<--send | --respond | --counter> [context or path to incoming notice]`, so you pick one mode flag and can follow it with context or a file path. To triage a notice saved as a PDF, for example:

```
/ip-legal:takedown --respond ~/Downloads/youtube-takedown-notice.pdf
```

The plugin treats every output as a draft for attorney review, not a legal conclusion.